**When nobody with the top role can sign in**

Day-to-day administration does not stop if a Claude for Government organization loses its last Primary Owner who is able to sign in: users and settings stay manageable by Owners and by tenant administrators in the meantime. Whom to ask for a new Primary Owner depends on billing. An organization that manages its own billing account goes to Anthropic for the appointment, and any other organization asks a tenant administrator, who can promote a replacement.